**Seeing which levels add to a channel's instructions**

Instructions for Claude in a Slack channel add up: text from each settings level that sets it is joined, broadest first. A channel's instructions can therefore have several contributors, and the Anthropic Terraform provider's `anthropic_beta_claude_tag_slack_channels` data source reports them as a list. That list follows the joining order, starting from the broadest level, and holds nothing if no level supplies text. It is found at `items.sources.instructions`, typed as an Attributes List where the remaining `sources` members are plain Attributes.

```text
items.sources.instructions   (Attributes List)
items.sources.model          (Attributes)
```